**How to end an async tool call when the user cancels (Claude API)**

Async tool calls on Claude Platform continue running after Claude has received a `running` result. When a user cancels, or your process shuts down, the API places no obligation on you to close such a call. Leaving it open has a consequence, though: if the conversation is sent again later, the latest result still reads `running`, and Claude might wait for something that never comes. Close the call unless you are still able to deliver its real outcome.

1. **Write a `failed` result.** Open the `content` with whatever identifies the work, such as the job ID. Follow it with output you have not sent, and finish with the sentence `This tool call was stopped before it finished. Its outcome is unknown.`

```json
{
  "type": "tool_result",
  "tool_use_id": "toolu_01",
  "content": "Job 12: FAILED test_login. This tool call was stopped before it finished. Its outcome is unknown.",
  "status": "failed"
}
```

2. **Put it in `messages`.** Check whether a response from Claude comes after the call's last result. If none does, overwrite that result and do not add a second one. When the overwritten block is a progress update (a later running result that carries output), copy its output into the new block so that it survives.
3. **Answer open tool calls.** If the last response holds a `tool_use` block that has no result, answer it in the same message. For a held call to the `wait` tool, the recommended answer is `A result arrived.`
4. **Stop the work.** The `failed` status informs Claude and does nothing to the job, so your code has to halt it.

No request is needed if you have stopped work on the whole conversation, because the result applies whenever you next send it. If the conversation continues, include the result in your next request.